**Code review flagged "no permission policy" on my wrapped MCP tools. Is that a real problem?**

*I left it off because MCP tools in Managed Agents default to asking first.*

The reviewer is right. The `always_ask` default belongs to the MCP toolset. Once you wrap an MCP server's tools as custom tools in Claude Managed Agents (beta), they follow the custom tool default, which is `always_allow`. A declaration carrying only the type, name, description, and input schema gets that default, so add a permission policy to each tool.

The field is `permission_policy`, spelled `permissionPolicy` in the Java and PHP SDKs and `PermissionPolicy` in the C# and Go SDKs.